**Finance spotted charges from our warm-up requests. They produce zero tokens, so where is the cost coming from?**

The cost is on the input side. A Claude API pre-warm, a request sent with `max_tokens: 0` to fill the prompt cache ahead of traffic, bills no output tokens. It does write your prefix to the cache, though, and that write is charged normally. Look at `cache_creation_input_tokens` in the response's `usage` block to see the tokens being billed.

What the charge buys is speed: you pay for a cache write now in exchange for lower time to first token (TTFT) on the next real request. If nobody notices that first-request delay, as with a background job, the trade isn't worth making.